# Overrides and inherited values in workspace rate limits

An organization on the Claude API has rate limits, and a workspace within it can store its own values, called workspace-level overrides. The beta List Workspace Rate Limits endpoint reports these for one workspace at a time. It is called as `GET /v1/organizations/workspaces/{workspace_id}/rate_limits`, where the `workspace_id` path parameter holds the ID of the workspace to inspect.

Limits are organized into groups, such as a model group or the batch group, and each group has limiter types, such as `requests_per_minute`. The response is an object with two fields: a `next_page` cursor and a `data` array of `BetaWorkspaceRateLimit` entries, one per group. Every entry carries `group`, `limits`, `models`, `rate_limit_id`, `workspace_id` and a `type` that is always `"workspace_rate_limit"`.

How much appears in `data` depends on the `include_inherited` query parameter. Its default is `false`, which restricts the answer to the groups and limiter types that have a workspace-level override. Setting `include_inherited=true` widens it to every group with organization-level limits that the workspace can see, even a group that the workspace has never overridden. Each group then shows the values inherited from the organization together with the workspace's own overrides.

The two kinds of value are told apart by `source.type` on each limit. A `source.type` of `"workspace"` means that an override is stored, and `value` is that override. A `source.type` of `"organization"` means that no override is stored, so the organization's value applies. Organization-sourced values are listed only when `include_inherited` is `true`, and for them `value` equals `org_limit`, the field that holds the organization-level figure.